**Q: Things I can reach by hand as an admin seem off limits to my timed agent. Shouldn't a scheduled deployment inherit my admin rights on self-hosted Claude Managed Agents?**

It doesn't. A scheduled deployment runs an agent at set times, and what its runs can access depends on the credential that created it. If you created it with your personal sign-in, each run acts as you but has only the default access of the `user` role. Your administrator status doesn't carry over to the runs.

The other option is the server API key. A scheduled deployment created with that key gives its runs an administrator's access, so use the key at creation time when the recurring job needs that level of access.